**Exercise: find the errors in this MCP agent definition**

The fragment below is meant for creating an agent in Claude Managed Agents (beta). `mcp_servers` declares Model Context Protocol (MCP) servers, and `tools` holds the `mcp_toolset` entries that configure their tools. The URLs are placeholders. Four things are wrong.

```json
{
  "mcp_servers": [
    { "type": "url", "name": "tickets", "url": "https://a.example.com/mcp/" },
    { "type": "url", "name": "tickets", "url": "https://b.example.com/mcp/" },
    { "name": "calendar", "url": "https://c.example.com/mcp/" }
  ],
  "tools": [
    {
      "type": "mcp_toolset",
      "mcp_server_name": "tickets",
      "configs": [{ "type": "list_issues", "name": "list_issues", "enabled": true }]
    }
  ]
}
```

**Answers**

1. Two servers are named `tickets`. Names have to be unique within the array, so one of them needs a new name of 1–255 characters, along with a toolset of its own.
2. The `calendar` entry lacks `type`. Every entry requires `type` with the value `"url"`, a `name`, and a `url` of up to 2,048 characters.
3. No `mcp_toolset` refers to `calendar`. The API rejects a definition that has an unreferenced server, and it rejects the reverse case too, a toolset whose `mcp_server_name` matches no declared server.
4. The `configs` item has a `type` key. Entries in the built-in agent toolset take one, but MCP tool entries do not. The web settings of `web_search` and `web_fetch` would be equally out of place, since they do not apply to MCP tools.

**Follow-up.** How many more servers could the corrected agent declare? Seventeen, because an agent may declare up to 20.

In other SDKs the array is named `mcpServers` (Java, PHP), `McpServers` (C#) or `MCPServers` (Go).